**Q: What sequence of calls does crm-autopilot make when it needs something from Salesforce?**

Every Salesforce step in the `crm-autopilot` skill, from Anthropic's small-business plugin, follows the same three-beat flow over the four tools that Salesforce's Headless 360 server exposes: `discover`, `describe`, `dispatch_readonly` and `dispatch`.

1. `discover` takes a need in plain words, such as "find a contact by email" or "log a completed call", and returns ranked operations.
2. `describe` shows the chosen operation's parameters and any ordered steps, which are read before calling.
3. `dispatch_readonly` or `dispatch` makes the call, the first for reads and the second for a write the owner approved.

The skill says never to skip `describe`, because parameter names belong to the operation and not to the skill's reference file, `salesforce-fields.md`.